Understanding the rule format comes before listing any rules in the hookify plugin from Anthropic's claude-plugins-official repository. The `/hookify:list` command, which shows a project's configured rules, puts a preparatory instruction ahead of its numbered steps of finding files, reading them and building a table. Claude is told to begin by loading a skill so that it knows how rules are written, and the skill named for this is `hookify:writing-rules`.